Keeping treatment assignment hidden for the whole study takes several measures written into the protocol: every arm is administered the same way, labels are blinded and show the study ID and randomization number, and methods such as identical packaging, masked labeling and an identical-looking placebo are described. The text also names the blinded parties among data analysts, outcome assessors, investigators and participants. Claude covers these blinding methods in Section 6.4 when Anthropic's clinical-trial-protocol skill (anthropics/healthcare repository) drafts a blinded trial.